A junior copywriter is asked for the words a creator will speak in an ad for a desk lamp. His drafts sound like television commercials, while the client wants something that feels like a person chatting.

The `ugc-creator-script` skill targets this task. It comes with UGC Video Ads Skills - Automations.app, an instruction-only Claude marketplace plugin for user-generated content (UGC) video ads. The listing says the skill plans or drafts conversational UGC video ad scripts using a supplied product brief, an authentic creator voice, timed beats, evidence and a clear CTA, or call to action.

The product brief is supplied to the skill, so the copywriter brings the client's brief for the lamp. He can ask for either a plan or a draft, with its beats timed, evidence included and a clear CTA.